Seeing every line item for a month in Xero takes more than one call, since no monthly transaction-register read exists there. Supplier invoices and customer invoices, paid or unpaid, are fetched by `get_bills` and `get_invoices` respectively, each with `include_line_items=true`. Reconciled and unreconciled bank-feed lines are fetched by `get_bank_account_transactions`. Together these three pulls form the register that the month-end-prep skill in Anthropic's Small Business plugin uses to close a Xero ledger.